An agency developer juggles Claude Code sessions for six clients. Before a call about the bakery's website she opens agent view, the list of Claude Code sessions shown by `claude agents`, and has to pick the two relevant sessions out of twenty.

A flag narrows the list. Claude Code 2.1.141, released May 13, 2026, added `claude agents --cwd <path>` to scope the session list to a directory. She passes the folder of the bakery project:

```
claude agents --cwd ~/clients/bakery-site
```

The list is then scoped to that directory, so the other clients' work is out of her way during the call. Agent view itself had been introduced as a Research Preview two days earlier, in version 2.1.139 on May 11, 2026.